"request blocked: this Google credential only works for requests to Google API hosts" is the reason attached to an HTTP 403 that Claude can report in Claude Tag. It concerns a Google Cloud identity connected through federated agent access, and it means that Claude tried to send the Google Cloud credential to a host that Google doesn't serve. The credential is attached only to requests for `googleapis.com`, the subdomains of `googleapis.com`, and the subdomains of `clients6.google.com`.